Hobby sewers put questions to a pattern assistant whose instructions contain a long fitting manual. Its developer wants the manual, specifically, to be the text marked for reuse, and does not want the API to pick the spot.

That calls for manual cache control, the fine-grained form of prompt caching in the Claude API. Here `cache_control` is a key inside the content block to be cached, alongside `type` and `text`. For a system prompt, `system` therefore becomes a list of blocks. With the Python SDK:

```python
import anthropic

client = anthropic.Anthropic()
response = client.messages.create(
    model="claude-opus-5-6",
    max_tokens=16000,
    system=[{
        "type": "text",
        "text": "You are an expert on this large document...",
        "cache_control": {"type": "ephemeral"}
    }],
    messages=[{"role": "user", "content": "Summarize the key points"}]
)
```

The manual's text replaces the placeholder. Written this way, the entry gets the default time-to-live of 5 minutes. Changing any byte of the prefix invalidates everything after that byte.